**Can I relabel a pinned model in Claude Code's `/model` picker? Mine just says "Custom Opus model."**

Yes. Three companion environment variables describe a pinned Opus model on a third-party provider:

- `ANTHROPIC_DEFAULT_OPUS_MODEL_NAME` sets the display name in the `/model` picker. When it is unset, the row shows the model's name if Claude Code recognizes the pinned ID, and the ID otherwise.
- `ANTHROPIC_DEFAULT_OPUS_MODEL_DESCRIPTION` sets the description. The default one begins `Custom Opus model`, which is the text you're seeing.
- `ANTHROPIC_DEFAULT_OPUS_MODEL_SUPPORTED_CAPABILITIES` takes a comma-separated list of capabilities the model supports.

The same `_NAME`, `_DESCRIPTION`, and `_SUPPORTED_CAPABILITIES` suffixes work for `ANTHROPIC_DEFAULT_SONNET_MODEL`, `ANTHROPIC_DEFAULT_HAIKU_MODEL`, `ANTHROPIC_DEFAULT_FABLE_MODEL`, and `ANTHROPIC_CUSTOM_MODEL_OPTION`. For example, `ANTHROPIC_DEFAULT_SONNET_MODEL_NAME` names a pinned Sonnet model.